# Worked example: getting a PyPI-packaged MCP server into the MCP Registry

Dana maintains a weather server for the Model Context Protocol (MCP), distributed as a PyPI package. Her GitHub username is `my-username`, her `server.json` names the server `io.github.my-username/weather`, and she uses the `mcp-publisher` CLI. The MCP Registry is in preview, so she knows that breaking changes or data resets may occur before general availability.

**First attempt.** `mcp-publisher publish` fails with "Invalid or expired Registry JWT token". Dana uses GitHub-based authentication, so she fixes it by logging in again:

```bash
mcp-publisher login github
```

**Second attempt.** Now the message is "Registry validation failed for package", which directs her to the ownership-verification marker. PyPI packages, like NuGet packages, carry it in the package README as an `mcp-name: <server-name>` line, and an HTML comment is accepted as an alternative. Her README has neither, so she makes sure that the package includes this line:

```text
mcp-name: io.github.my-username/weather
```

**Third attempt.** The command prints "✓ Successfully published".

**Verification.** Dana confirms the result through the MCP Registry API. She calls `/v0.1/servers` and supplies the server name as the value of `search`:

```bash
curl "https://registry.modelcontextprotocol.io/v0.1/servers?search=io.github.my-username/weather"
```

The reply is a JSON object with a `servers` array at the top level, shown here with other fields omitted:

```text
{"servers":[{ ... "name":"io.github.my-username/weather" ... }]}
```

Her server's metadata is in the array, which is what a successful publication looks like in the search results.